Suppose the same Security posture activity ends up in your SIEM (security information and event management system) more than once. A rule with a threshold, such as one that looks for many attestation changes by a single person, would then see a higher total than the Compliance API Activity Feed's distinct activities support. The guidance for Anthropic's sample detection rules is to remove duplicates before counting, using the activity's `id` field.